**Design note: should our Claude coding agent use an advisor?**

*Proposal.* Adopt the advisor pattern, in which a cheaper Claude model (the executor) runs the agent loop and consults a frontier Claude model on hard decisions. It is one of exactly two measured shapes in which two models beat one, the other being the orchestrator. Either is an architecture change and needs validating as one.

*When it pays.* Two conditions must hold together. The capability gap between the models has to be wide, and the executor has to actually consult.

*Main risk.* The consult rate, meaning the share of tasks on which the executor asks for advice, is fragile. Reducing effort can take a pairing from consulting on most tasks to consulting on almost none, at which point it scores below the executor working alone. Deciding well when to consult takes a cheap signal. Leaving the executor to spot the hard cases asks it for exactly the judgment it is missing.

*Baselines to collect first.* On Anthropic's coding benchmark, the flagship advisor pairing ended up roughly on the executor model's own effort curve, so the advisor delivered about what extra effort would have. Before building anything, we sweep effort on the executor and price the stronger model by itself.

*Routing cost.* Any design that moves a single conversation between models inherits the costs of a mid-conversation switch. The prompt cache starts cold, and reasoning is dropped wherever the incoming model cannot read the previous model's thinking blocks.

*Decision.* Gather both baselines, identify a cheap gating signal, and track consult rate in every trial of the pairing.